`EnvironmentCreateParams` is the outermost builder when creating a Claude Managed Agents (beta) cloud environment with the Anthropic Java SDK. It takes a name and a config. The config is a `BetaCloudConfigParams`, whose `networking` setting accepts a `BetaLimitedNetworkParams` for limited networking. Here both `allowPackageManagers` and `allowMcpServers` are set to true.

```java
var environment = client.beta().environments().create(EnvironmentCreateParams.builder()
    .name("my-dev-env")
    .config(BetaCloudConfigParams.builder()
        .networking(BetaLimitedNetworkParams.builder()
            .allowPackageManagers(true)
            .allowMcpServers(true)
            .build())
        .build())
    .build());
```